**Worked example: one member's usage labels as unified Claude goes on and off**

Priya belongs to a Team organization. During January 2027, before the separate chat and Cowork experience ends on February 1, 2027, an owner tries the new unified Claude experience (chat and Cowork in a single conversation) by changing the Chat and Cowork unified setting.

| Period | Priya has unified access? | Where her chat and Cowork usage is reported |
|---|---|---|
| Week 1 | No | Chat or Cowork |
| Week 2 | Yes, for the first time | Chat and Cowork unified |
| Week 3 | No, the owner turned it off | Chat and Cowork again |

Each label depends on whether Priya had access at the moment she did the work, because counting follows the member. For the same reason, the organization's report for a single day can contain all three lines.

Nothing is rewritten afterward. Her unified data starts on the first day of access in week 2, and week 1 stays under Chat or Cowork. When the owner switches the setting off, week 2 keeps its Chat and Cowork unified label, and only new usage returns to the older lines.

Suppose an admin now asks how many people used Claude. Priya can be active in more than one product, so adding the active users of Chat, Cowork, and Chat and Cowork unified could count her two or three times. The overall active users count is the figure to use for a number of people.